**Resume refusals that call for a retry**

A dropped connection can make Claude Desktop's resume refuse a Linux or macOS SSH host, and so can a host that hasn't yet reported which Claude Code or launcher it has. Another attempt by the user is the response in both cases. The device's `main.log` identifies them by the final word of its newest line on whether conversations on the host may be resumed: `lost`, `no_claude_code` or `launcher_file_not_told`.